Asking a trial participant "Have you noticed any dry mouth since you started the study medication?" targets a specific event, so an adverse event reported in reply is solicited. When the report comes with no prompting, or after a general question like "Have you noticed anything different since you started the study", the event is unsolicited. FDA-Clinical-Protocol-Template.md, in the clinical-trial-protocol skill of Anthropic's anthropics/healthcare GitHub repository, draws this distinction in its section 8.3.4.